Five Slack tasks have their own slash command in Claude Code once the Slack plugin from Anthropic's `knowledge-work-plugins` repository is loaded. Summarizing a channel's recent activity is handled by `/slack:summarize-channel`, and locating discussions about a topic by `/slack:find-discussions`. Writing an announcement goes through `/slack:draft-announcement`, a standup update comes from `/slack:standup`, and a digest covering several channels comes from `/slack:channel-digest`. These five make up the full command list of the Slack plugin.